**Is the EFS bucket an organization-wide choice?**

*I thought we picked one bucket for the whole org. Now a team wants its workspace on a bucket it manages, possibly in Google Cloud Storage.*

The choice is made per workspace. With Enterprise Frontier Safeguards (EFS, in beta) on Claude Platform or Claude Platform on AWS, each workspace can point at its own customer-owned bucket, and you select that bucket in the Claude Console.

Google Cloud Storage is where to slow down. Anthropic limits the number of buckets and workspaces there, so talk to your Anthropic account team before the team goes ahead. Also note that Google Cloud Storage is an option on Claude Platform but not on Claude Platform on AWS, which supports Amazon S3.